A furniture retailer runs product-description agents in two environments on self-hosted Claude Managed Agents on Kubernetes. The new release is fully stopped, and the developer must bring the old one up without mixing the pieces.

The server chart deploys first, from the top directory of the old release's archive:

```bash
helm upgrade cma-server kubernetes/server/chart --namespace cma-server -f cma-server-values.yaml --wait
```

If the deployment uses autoscaling, this usual `helm upgrade` doesn't start stopped servers, and separate steps for autoscaled servers are needed.

Once Helm succeeds, the sandbox chart follows:

```bash
helm upgrade cma kubernetes/chart --namespace cma -f cma-values.yaml --wait
```

That command runs once for each environment, so the retailer runs it twice. Each run uses the environment's own Helm release name, namespace, and sandbox values file.